Research Only mode of the clinical-trial-protocol skill, in Anthropic's anthropics/healthcare GitHub repository, ends with a "RESEARCH COMPLETE" message. It reports four key findings: the number of similar trials found, the recommended pathway, the number of FDA guidance documents identified and the recommended study design. Two choices follow. Option 1 sets `execution_mode = "full_protocol"` and continues with full protocol generation, steps 2-5, starting from Step 2 because Steps 0 and 1 are complete. Option 2 exits so the user can review the summary saved at `waypoints/research_summary.md`.